Where does the SMTP password go in a self-hosted Claude Managed Agents deployment? It goes in the server's environment and never in the settings file. Docker Compose and Kubernetes deployments put the SMTP host, port, sender, recipients, sign-in name and console address in the settings file, and leave this one value out of it. The variable is `CMA_MAIL__PASSWORD`, which sets `mail.password`, the password that goes with the name in `mail.username`.